Immersive mode in a Zoom Layers API app, the mode in which a custom layout replaces the gallery view, comes with a condition stated in the Zoom plugin's Immersive Experiences guide: all participants must be in immersive mode and rendering the same layout. The host typically controls changes to that layout and broadcasts them through the developer's own backend, for which the guide names Socket.io and WebSocket.